**When `--force-conflicts` applies**

`--force-conflicts` has one stated use in the self-hosted Claude Managed Agents move to Agent Sandbox `v1beta1` on GKE: the sandbox chart's `helm upgrade` failed, and a conflict on `.spec.replicas` was the only failure. The retry covers the entire environment switch, meaning warm-pool deletion, chart upgrade and restart, using the environment's own namespace, Helm release, values files and `--set` options:

```bash
kubectl -n cma delete sandboxwarmpools --all
helm upgrade cma kubernetes/chart --namespace cma -f cma-values.yaml --wait --force-conflicts
kubectl -n cma rollout restart deployment
```